# How long Claude Code keeps transcripts

Claude Code stores session transcripts and other application data, and the `cleanupPeriodDays` setting decides how many days it keeps them before deleting them. The default is `30`. The value is a whole number of days, at least `1`, and the key works in any of the four settings files: user (`~/.claude/settings.json`), project (`.claude/settings.json`), local (`.claude/settings.local.json`), or the managed settings that an organization deploys.

```json
{
  "cleanupPeriodDays": 20
}
```

Deletion happens in a background sweep. Claude Code sometimes delays or skips that sweep, so a file can survive longer than the configured period, and the number is not an exact deletion date. When the sweep does remove a transcript, it shows no message. The visible effect is that the session is gone from the `/resume` picker.

Zero is not a way to switch cleanup off. Because the minimum is `1`, a value of `0` fails validation. Someone who wants to keep transcripts for a long time should choose a large number such as `3650`.

One group of transcripts follows different rules. By default, sessions that were started or last continued in Claude Desktop or Cowork keep their transcripts beyond the `cleanupPeriodDays` period, no matter what value a user, project or local settings file gives the key. The period does still govern those transcripts in some cases, and the HIPAA configuration is one of them.